The **Allowed organizations** list names the organizations whose accounts stay usable in Claude Desktop when a Claude Enterprise organization blocks other accounts. If another organization's block shuts out yours, ask its administrators to add your organization's ID to their list. You find that ID in the Enterprise Admin Console, in **Value** under **Desktop sign-in** on the **Connection** page. For an organization that doesn't use the admin console, the list is under **Security** in **Organization settings > Organization and access**.